Last month, a designer at a board-game publisher shared a Claude artifact with an outside printer. Now that the company's Claude Enterprise organization is being limited to studio networks, a developer must work out what the limit touches.

The Claude Enterprise IP allowlist (beta) removes organization access for users outside the list in Claude in a browser, the desktop apps, and the mobile apps. It does the same in Claude in Chrome, the Office add-ins, Cowork, and Remote Tools, and in Claude Code when users sign in with their Claude account. Connectors and artifacts within these apps are included.

The printer's artifact is the exception: artifacts that a user shared outside the organization aren't covered. Three products also fall outside the allowlist, namely Claude Design, Claude in Slack, and Claude Academy.